The cold-start-interview skill in Anthropic's ip-legal plugin (claude-for-legal repository) describes the practice profile as a document about the user's practice, one they will read and edit, and states that it is not a config file. For that reason it tells Claude to use the user's own words where it can. Before writing, Claude is also told to re-read whatever was shared in Part 3 of the interview (portfolio, templates, playbook, OSS policy) and not to rely on memory from earlier in the conversation.